**My agent skips a tool call when a turn spans several responses**

*Long agent turns on the Claude API now pause and resume a few times with the Resumable Messages beta. When the last response says `tool_use`, I run the calls in that response and move on. Some calls never execute.*

You're looking at one response when the unit is the whole turn. Earlier responses of the same turn can contain tool calls too, and your loop misses them.

When a response has no `available` resumption token and its `stop_reason` is `tool_use`, do two things in order. First, add that response's `content` to the turn's `assistant` message. Then handle the client tools, meaning the tools your application runs, with the earlier responses' calls taken into account alongside the latest ones.